# How to bring an MCP auditability problem to the Financial Services Interest Group

The Financial Services Interest Group (FSIG) is the Model Context Protocol (MCP) Interest Group (IG) in which people from regulated financial institutions identify shared adoption and interoperability problems, trade implementation experience, and link their needs to existing protocol capabilities and community work. Auditability and operational control is one of its in-scope topics.

1. **State the problem in FSIG's terms.** The question it examines is what a financial institution needs to know about an MCP tool call in order to review an action or investigate an incident.
2. **Separate out general security analysis.** Threat modeling and attack-surface analysis for MCP as a whole belong to the Security IG. FSIG gives that group financial-sector requirements and incident review use cases, and it consumes the Security IG's threat models in return.
3. **Note the related groups.** FSIG carries use cases about observing tool calls to the Interceptors Working Group (WG). It provides requirements to the Tool Annotations IG, whose trust and sensitivity annotations are directly relevant to financial tool exposure. If the problem touches financial supply-chain or admission concerns, it intersects with the Registry WG's work on server provenance and publishing metadata.
4. **Raise it with the group.** FSIG is open to anyone through the `#financial-services-ig` channel on the MCP Contributors Discord, where Facilitators invite agenda suggestions in a thread before each meeting. The Facilitators for the initial term are Peder Holdgaard Pedersen (Saxo Bank, @PederHP on GitHub) and Sambhav Kothari (Bloomberg, @sambhav on GitHub).